**`/model` under `-p`: will it overwrite my default?**

*I run Claude Code non-interactively and want to switch models with `/model` there. Interactively that command changes my saved default. Same thing here?*

No. In non-interactive mode with `-p`, you pass `/model` a model argument, and that choice isn't saved as your default. Your default for new sessions stays as it was. Using `/model` this way requires Claude Code v2.1.205 or later, so check your version first.

Interactive sessions behave as you describe: `/model [model]` switches the model and saves it as the default for new sessions, unless you open the picker with no argument and press `s` on a row to switch for the current session only.